**`navigate`, `type` and `screenshot`: what each returns**

`navigate` (input `url`) and `type` (input `text`) are members of the Claude API's browser use tool that your application answers with text. `screenshot` differs: its result content is a list holding a base64 PNG image block of the captured viewport. In Python, with `png_base64` as the encoded capture:

```python
content = [
    {
        "type": "image",
        "source": {"type": "base64", "media_type": "image/png", "data": png_base64},
    }
]
```

A real executor, the code that drives the browser, also adds a `browser_state` block to navigation and tab-management results.